Extra delay on a Claude API request that carries a large JSON schema can come from work done before Claude has started running. A developer looking into response time for structured outputs should count schema size as a possible factor. The cause is compilation: the API compiles the JSON output schema given in `output_config.format` ahead of the model run.